After receiving a probability that a trial will meet its goal, a clinical development lead asks what happens if one assumption changes. She would like to rerun the model without editing code or installing extra libraries. The Clinical Trial Forecast skill in the anthropics/life-sciences repository sets requirements for this in its simulation brief, the prompt for the agent that writes the simulation program. That program, `simulate.py`, may use only numpy, scipy and the Python standard library. It must also accept two command-line overrides:

```
--scenario <id>
--set <param_id>=<value>
```

The first takes a scenario's id. The second takes a parameter's id and the value to give it. She would add either one to the `python3 simulate.py` command to try her changed assumption.